The customer token in Zoom Cobrowse is the JWT (JSON Web Token) for the customer role, identified by `role_type=1`. As described in the "Two Roles Pattern" guide of the partner-built Zoom plugin for Claude, the customer browser SDK uses this token to start or share the session. In most real implementations it is the second object created, coming after the server-side customer session record and before the agent token.